A trivia night hosting platform keeps its setup steps in a shared Python notebook. The maintainer wants one cell that announces the company's S3 bucket to Anthropic and prints enough output to confirm it worked.

The Anthropic Python SDK covers this with the External Storage methods of the Admin API. An External Storage is Anthropic's record of a bucket for customer-owned storage in Enterprise Frontier Safeguards (EFS, in beta).

```python
import anthropic

client = anthropic.Anthropic()

storage = client.beta.organization.external_storage.create(
    display_name="Claude retention",
    provider_config={
        "type": "aws",
        "account_id": "111122223333",
        "bucket_name": "acme-claude-retention",
        "region": "us-east-1",
    },
)

print(f"id: {storage.id}")
print(f"status: {storage.status.type}")
```

Before running the cell, the maintainer replaces the sample account, name and region with real values, sets `ANTHROPIC_AUTH_TOKEN` to an `org:admin` access token from an admin-role account, and unsets `ANTHROPIC_API_KEY`. The first printed line is the `estrg_` ID that later steps need.